Owen administers the network layer for a logistics company and knows HTTP caching well. Looking at traffic from a Model Context Protocol (MCP) server, he wonders how a cache is supposed to tell whether a list of templates may be reused for everyone or only for the caller who asked.

In MCP specification 2026-07-28, the answer sits in the result body. The `ListPromptsResult` returned for a `prompts/list` request has a required field, `cacheScope`, that indicates the intended scope of the cached response. It accepts two values:

```ts
cacheScope: "public" | "private";
```

The pair is analogous to HTTP `Cache-Control: public` versus `Cache-Control: private`, so Owen's existing intuition carries over. Because the field is required, a server on this version states one of the two values in every `ListPromptsResult`, and his cache logic can branch on it.